**Waking an on-call agent without asking every minute**

Rosa runs operations for a payments team. Her agent asks the incident system once a minute whether anything has broken, and she wants incidents to arrive by themselves. Webhook delivery in the Model Context Protocol (MCP) Events Extension fits. It is defined in SEP-3415 (created 2026-10-05, status Final). Her client registers an `https` callback URL through `events/subscribe`, which requires an authenticated principal. The MCP server then POSTs each event to that URL as it occurs, as JSON with five fields: `eventId`, `name`, `timestamp`, `data` and `cursor`. With the signature and subscription headers left out, a delivery looks like this:

```
POST https://proxy.example.com/hooks/client123
Content-Type: application/json

{
  "eventId": "evt_789",
  "name": "incident.created",
  "timestamp": "2026-02-19T16:00:00Z",
  "data": {
    "incidentId": "INC-1234",
    "title": "Database connection pool exhausted",
    "severity": "P1"
  },
  "cursor": "cursor_xyz"
}
```

Webhook is one of three delivery modes and none is mandatory, so Rosa checks `events/list` to confirm that the event type supports it.